An eval for a Claude feature should be reproducible, which is hard when the feature pulls from data that lives outside the app, like a search index, a database or a customer's private documents. Spot that reliance early, while still working out what is being evaluated, because the rest of the eval design depends on what is available to handle it. The remedy is a set of fixtures or a test instance.